# Choosing status labels for a dashboard after an interrupt

A dashboard over Claude Managed Agents (beta) has to label each dynamic workflow run, meaning one execution of a workflow the agent wrote, with its own phases and threads. Labels become difficult once an operator sends `user.interrupt` to the primary thread, because that stops the agent's turn and leaves the runs open.

**Avoid "Paused".** The session's runs might pause or might keep running, and their events might not show which. A label such as "Open, state unknown" claims only what the client knows.

**Avoid "Safe to leave".** If a run did pause, its lifetime might keep passing, and the run can end with `timeout_error`. Prompt the operator to decide soon.

**Show "Stopped" only on evidence.** No event the dashboard sends ends a run. A Stop button sends a `user.message` that asks the agent to stop its runs:

```text
Stop your workflow runs.
```

Switch the label when the run ends with `result.type: "stopped"`. If the session is `idle` with `budget_reached`, the message returns 400, so the button should tell the operator to raise or remove the budget first.

**Drive final labels from the run's event, not from the agent's reply.** A run that ends after the interrupt still sends `workflow_run.status_ended`. The agent normally takes a turn on the notice that a run has ended, but after an interrupt that turn might not come. A dashboard that waits for the agent's summary could wait indefinitely. It has two ways forward: read the run's `result` directly and display it, or send a `user.message`.